**When Anthropic's data use terms govern Claude for Microsoft 365 on a third-party platform**

Anthropic's own data use terms cover the Claude for Microsoft 365 add-ins on the platform where Anthropic runs the Claude models as an independent processor for Microsoft. Placing a gateway in the path makes no difference, since direct and gateway connections are treated alike. If the deployment is of the kind hosted on Anthropic, rather than on Azure, Anthropic's infrastructure handles the prompts and responses. The platform with this arrangement is Microsoft Foundry.